**I want to send my designer a picture and a short clip of the app that Claude is running in the simulator. Can Claude Code Desktop capture those, and where do the files end up?**

It can capture both from the iOS Simulator pane, the live device view beside your conversation that is in public beta in Claude Code Desktop on macOS. Press **Cmd+S** to save a screenshot, or **Cmd+R** to save a screen recording. The pane's capture buttons do the same jobs if you prefer clicking. Screenshots and recordings are both saved to your Desktop, so look there for the files to send.